Contact your legal and finance teams early, because they and other teams hold most of the answers for the Enterprise Frontier Safeguards application (the Anthropic program is in beta). A company needs one or more public figures from finance, chosen from number of employees, funding raised, valuation, or revenue, along with where the figure was published. From legal it needs the majority owner plus any record of ownership, the registration date, number, and country, and the legal name and addresses. An applicant not yet identity-verified in the Verification Portal also submits a selfie and government ID.